Claude Fable 5.2, Claude Fable 5.1 and Claude Fable 5 each accept a task budget, which is an advisory token total for an agentic loop sent through the Messages API in beta. Support spans the Claude API, Claude Platform on AWS, Claude Models on Google Cloud (Anthropic managed), Claude Models on Google Cloud (Google managed) and Microsoft Foundry (hosted on Anthropic). The exception is Microsoft Foundry (hosted on Azure), where no Fable model is listed for task budgets.